The Spend Limits API for Claude Enterprise organizations is exposed in the beta namespace of the Anthropic SDKs and the `ant` CLI. Each client spells the accessor in its own style, and C# and Go share one form:

```text
ant CLI      ant beta:organization:spend-limits
Python       client.beta.organization.spend_limits
TypeScript   client.beta.organization.spendLimits
C#, Go       client.Beta.Organization.SpendLimits
Java         client.beta().organization().spendLimits()
PHP          $client->beta->organization->spendLimits
Rust         client.beta().organization().spend_limits()
```

In Java and Rust each step of the path is a method call.